`(anthropic.BetaToolResultBlockParamContentUnion, error)` is the pair that a handler returns under the Claude API Go SDK's beta tool runner. An approval-gated `send_email` handler fills it in these ways:

```go
// denial
return anthropic.BetaToolResultBlockParamContentUnion{}, fmt.Errorf("denied by the user: %s", input.To)
// sendEmail failed
return anthropic.BetaToolResultBlockParamContentUnion{}, err
// success
return anthropic.BetaToolResultBlockParamContentUnion{
    OfText: &anthropic.BetaTextBlockParam{Text: "sent to " + input.To},
}, nil
```

The first two leave the union empty and supply a non-nil error. Only the success path sets `OfText`, and it returns `nil` as the error.